A database developer benchmarks a storage engine on Linux inside a sandbox, and the calls that set up its asynchronous I/O are refused. The engine never opens a local socket, so he wonders why a socket rule would affect it.

The engine uses io_uring, and Anthropic Sandbox Runtime (srt) blocks that interface on purpose. Its seccomp syscall filter blocks `socket(AF_UNIX, ...)` to stop new Unix domain sockets from being created. It also blocks three more syscalls: `io_uring_setup`, `io_uring_enter` and `io_uring_register`.

The reason is `IORING_OP_SOCKET`. On Linux 5.19+, that io_uring operation would otherwise bypass the `socket()` rule. The filter closes this route by blocking all three syscalls, which is why his engine's io_uring calls are stopped as well.